Named entity recognition, relation extraction, entity resolution, and entity summarization are four classical tasks in constructing a knowledge graph. Anthropic's claude-cookbooks repository on GitHub has a tutorial that uses Claude for all four of them, starting from unstructured text. That tutorial is found in the `capabilities/knowledge_graph` directory and is called Knowledge Graph Construction with Claude.